**Why does ZDR keep coming up when people discuss Access Transparency? They sound unrelated.**

They share a boundary. Access Transparency, which records views of your content by Anthropic personnel, covers the same APIs and features that zero data retention (ZDR) covers. To see which ones qualify, read the feature eligibility table in Anthropic's data retention guide and look for those marked ZDR eligible. Whatever ZDR leaves out gets no Access Transparency records, and examples include the Files API, the Message Batches API and Anthropic-hosted stateful applications. ZDR eligibility isn't sufficient alone, because the product or platform must also be listed as covered in the Surface eligibility table.